Suppose that an MCP App view, a rendered instance of the app's UI, sits inline in a Claude conversation and asks to go `fullscreen`. Two things can follow. On a grant, the view moves, and host context changes arrive afterward with its new `displayMode` and its new size. On a refusal, the view remains where it was. The value that separates the two cases is the `mode` field in the result of the MCP Apps SDK's `requestDisplayMode` call: `fullscreen` after a grant, and the mode the view already had (`inline` in this example) after a refusal.